Three PDFs of 40 pages each add up to 120 pages when they travel in one request to Claude. That total is too high if the request's context window is under 1M tokens, where the ceiling is 100 pages, and it is acceptable otherwise, where the ceiling is 600. Size is also counted across the whole payload, including non-PDF content, against 128 MB on the first-party Claude API (the figure varies by platform). These ceilings are the page and request size limits of Claude's PDF support.